**Worked example: a hiring tool meets an outdated policy**

This walkthrough follows the illustrative hiring case in the `policy-monitor` skill of the ai-governance-legal plugin (anthropics/claude-for-legal). A company's AI policy says "we do not use AI in employment decisions." An AI Impact Assessment (AIA) has since approved an AI-assisted hiring screening tool on condition of human review.

**Step 1: Extract.** During a sweep, the skill tells Claude to pull seven items from every AIA: the approved use case, the description of the AI system, the deployment mode (assistive, augmentative or automated), the conditions imposed, the affected parties, the vendor used, and any requirement to disclose to affected individuals. Here the use case is hiring screening and the condition is human review.

**Step 2: Flag.** Claude checks the AIA for four problems: a use case missing from the use case registry, an approval with conditions that the policy does not reflect, an added vendor that the policy does not cover, and an automated decision deployed where the policy implies human oversight.

**Step 3: Classify.** A gap is REQUIRED when an output contradicts a policy commitment, or when an approved use case has no policy coverage and affects external parties. Leaving such a gap open creates a material misrepresentation. The hiring tool meets the first test, because AI is involved in employment decisions even with a person reviewing, and "We do not use AI" is no longer accurate.

**Step 4: Write the entry.** In the sweep report, a REQUIRED gap names the file that triggered it, describes the new practice plainly, quotes the current policy (or says "No coverage"), states what is missing or inconsistent, and offers drafted policy text. That text should be specific and match the house style of the actual policy.